An IT administrator rolling out Claude Code's auto mode wants a checklist for describing the company to the classifier that reviews tool calls. A thorough `autoMode.environment` includes the company name and primary use, such as software development, infrastructure automation, or data engineering. It names every GitHub, GitLab, or Bitbucket org that developers push to, and the bucket names or prefixes that Claude should be able to read from and write to. It lists internal hostnames like `*.internal.example.com` and key internal services: CI, artifact registries, internal package indexes, and incident tooling. Additional context covers regulated-industry constraints, multi-tenant infrastructure, or compliance requirements that affect what the classifier should treat as risky.

```json
{
  "autoMode": {
    "environment": [
      "$defaults",
      "Organization: Acme Corp. Primary use: data engineering",
      "Source control: GitHub org github.example.com/acme-corp",
      "Trusted cloud buckets: s3://acme-builds, gs://acme-datasets",
      "Trusted internal domains: *.internal.example.com",
      "Key internal services: Jenkins at ci.example.com",
      "Additional context: multi-tenant infrastructure"
    ]
  }
}
```